An assistant built on Claude Managed Agents that should remember a user's preferences and project context needs a writable memory store, a public beta collection of text files that survives between sessions. The store must be named as the session starts, because it cannot be added later. In Python, with existing `agent`, `environment` and `store` objects, the call is `client.beta.sessions.create`:

```python
session = client.beta.sessions.create(
    agent=agent.id,
    environment_id=environment.id,
    resources=[{
        "type": "memory_store",
        "memory_store_id": store.id,
        "access": "read_write",
        "instructions": "User preferences and project context. Check before starting any task.",
    }],
)
```